Yuki is drawing the attendee list for a neighborhood association's web meetings. Beside each name she wants icons for camera on, muted, sharing, host and joined by phone, and she needs to know what data each person carries.

The `Participant` interface, Level 3 of the Zoom Video SDK for Web hierarchy, holds it. The Zoom plugin's navigation guide lists `userId` as a number and `displayName` as a string. Five fields are booleans: `bVideoOn`, `muted`, `sharerOn`, `bShareAudioOn` and `isHost`. The `audio` field is not a boolean; its value is `''`, `'computer'` or `'phone'`, so Yuki compares it with a string for her phone icon.

`client.getAllUser()` on the `VideoClient` returns `Participant[]`:

```js
for (const user of client.getAllUser()) {
  const cameraOn = user.bVideoOn;
  const onPhone = user.audio === 'phone';
}
```